Readers should not have to sit through the generation of an entire Claude API reply before they see its first word. Letting them begin at the first visible output, instead of after the last, is the job of streaming, and it belongs on requests that a user is watching. Developers should not expect it to remove every pause. When the model thinks first, the opening seconds of a streamed response can remain empty, since streaming by itself puts nothing into the thinking phase.